**Q: Quick check on the Anthropic Terraform provider: `max_items = 0` on `anthropic_workspaces` means no limit? And how do I get archived Workspaces too?**

That's right. `max_items` is a Number that caps how many items the `anthropic_workspaces` data source fetches, and when it is 0 or unset, all items are fetched. Archived Workspaces are controlled by the Boolean `include_archived`. A second Boolean, `include_default`, decides whether the organization's default Workspace is part of the response. This block asks for both kinds and stops at 50 items:

```hcl
data "anthropic_workspaces" "wide" {
  include_archived = true
  include_default  = true
  max_items        = 50
}
```

Dropping the `max_items` line, or setting it to 0, removes the cap.